The **Auto mode** tab of `/permissions` in the Claude Code CLI lets you view and edit the auto mode classifier's rules and its `environment` entries with no need to open a settings file. The classifier is what reviews tool calls in auto mode, and `environment` entries describe the repos, buckets and domains that it should trust. The tab is shown only when auto mode is available to your session, and the desktop app doesn't have it.

```text
/permissions
```